**Q: Variable isn't in the note at all. What does clinical-note-extract output?**

A: An explicit null with a reason. During Step 2 (Extract) of the clinical-note-extract skill in Anthropic's anthropics/healthcare repository, Claude scans the clinical note for candidate spans, which are passages of text that answer a given schema variable. If there are zero candidates, the skill has it emit this entry:

```json
{"name": "...", "value": null, "null_reason": "not_mentioned"}
```

The `name` identifies the schema variable, `value` is null, and `null_reason` is `not_mentioned`. There is no `span` in this entry, since no text in the note addresses the variable. The variable is kept in the output rather than left out or guessed.